An on-call engineer for a lab-notebook summarizer sees a customer's link attempt fail and is one click from unlinking the account "to reset it". The error is `user_profile_already_linked`, and its description starts `This user profile already has an active connection`.

That click would stop billing this profile's customer. In linked billing, a beta on Claude Platform, the message means the user profile the app sent is already tied to a different Claude organization. The person might simply be signed in to an account that can't approve for it.

The engineer should first ask the lab whether it wants to move to another organization. If it's staying, the connection remains, and any approval still needed comes from someone with the Admin or Billing role in the linked organization, using the same profile. If it's moving, the engineer follows the procedure for moving a customer to another organization.